**Q: When Claude Code switches models on its own after one of my messages gets flagged, I have to go set my effort level again, because it resets to the new model's default. Is that still how it works?**

No, that behavior was changed. Claude Code 2.1.287 (October 1, 2026) changed automatic model switches after a flagged message so that they keep your current effort level instead of adopting the new model's default. The change was specific to those automatic switches that follow a flagged message. If you still see the effort level reset in that situation, run `claude --version` to check whether your installation is older than 2.1.287.